**Q: `Unvalidated` in the Rust SDK still has a `request_id()`, so it gives me the HTTP request id like before, doesn't it?**

It's a different method with a reused name. In version 0.3.0 of the Anthropic SDK for Rust (2026-12-18), `Unvalidated` lost its own `field()`, `header()`, `request_id()` and `request_workspace_id()`. In the same release, its getters whose names ended in an underscore were renamed to `field()`, `header()`, `request_id()`, `fallback_from()` and `drag_from()`. The `request_id()`, `header()` and `field()` you see from 0.3.0 on are those renamed getters. To get headers and the request id, call `with_response()` or `raw()` instead.